After a routine dependency update, Dmitri's Go build breaks. The code that links each beta user profile to a customer in his tutoring platform's own database, and records when that customer onboarded, refers to fields that no longer exist.

The cause is version 2.19.0 of the Anthropic Go SDK (anthropic-sdk-go), released on 2026-12-07, which removed three fields from beta user profiles. Each has a replacement:

- `trust_grants` was removed along with its type; use `programs`.
- `external_id` was removed; use `external_user_details.reference_id`.
- `external_user_onboarded_at` was removed; use `external_user_details.onboarded_at`.

Dmitri's customer key and onboarding time therefore now sit inside `external_user_details` instead of at the top level of the profile. Any helper that named the old trust grants type has to be rewritten around `programs`.